Where a trim happens determines whether it counts as an edit. Some Claude models run a preserved-thinking check, and what it compares is the conversation as the client sent it to the Claude API. A client that removes old tool results from its own message array has changed that conversation, so the trim registers as an edit. Clearing done on the server leaves the sent conversation as it was. On these models the safe tools for shrinking history are therefore context editing and compaction, both server-side.